An MCPToolset (`"type": "mcp_toolset"`) with neither `default_config` nor `configs` leaves all of an MCP server's tools enabled. In Claude's beta MCP connector, which reaches remote Model Context Protocol servers from the Messages API, this bare form is the migration result for a server that had no `tool_configuration` under the deprecated `mcp-client-2025-04-04` header:

```json
"tools": [
  {"type": "mcp_toolset", "mcp_server_name": "example-mcp"}
]
```

The `mcp_server_name` value matches the `name` given in `mcp_servers`.